**Q: I'm working through the "Company 101" part of an initiation report using the initiating-coverage skill, and it's a long stretch of pages. What visuals does the template suggest for it?**

Company 101 covers pages 6-17, and the report template in Anthropic's anthropics/financial-services repository calls for 6-8 charts there. It lists eight, numbered 7 to 14:

- a business model diagram as a flow chart
- a horizontal company timeline
- funding history as a bar chart with a valuation line
- an organization chart
- a product portfolio matrix
- customer segmentation as a pie or tree map
- a geographic revenue breakdown
- customer cohort retention

The template wants these embedded within the text, not grouped on separate pages.